A high school geography teacher is preparing a unit on long-term global trends. She wants to find existing charts, look at the numbers behind them, place a few in her class materials, and credit whoever first collected the figures.

The Our World in Data plugin, listed in the Claude marketplace at claude.com/marketplace/plugins/our-world-in-data, is made for this kind of work. It provides agent skills for working with Our World in Data, and its listing names four abilities. The skills search published charts, explorers and articles. They fetch the data and metadata behind those items. They embed charts, and they cite the original sources.

Those four abilities match the teacher's four needs in order: finding, checking, embedding and crediting. To get the plugin, she opens its marketplace page and selects "Add to Claude".